A parking garage operator's agent adjusts monthly permits through the operator's own functions. The TypeScript client quits whenever the agent pauses, and some permit changes are left hanging because the agent was only waiting for a reply.

Claude Managed Agents reports a pause with the `session.status_idle` event, and that event carries a `stop_reason`. A stop reason of type `requires_action` means the session is waiting on the client, so the loop has to keep streaming. Only another stop reason justifies leaving. With `stream` as the session's open event stream:

```typescript
loop: for await (const event of stream) {
  switch (event.type) {
    // ...cases that answer custom tool calls
    case "session.status_idle":
      if (event.stop_reason.type !== "requires_action") {
        break loop;
      }
      break;
  }
}
```

Breaking out on every idle event would abandon a session that still needs an answer from the garage's code.